The Enterprise Admin Console for Claude Desktop 3P is obtained through an Anthropic representative. The organization asks its representative for the console and names a Primary Owner. Anthropic then creates a Claude Enterprise organization for the deployment and emails an invitation to the named person. To continue with the setup, an administrator needs the Owner or Primary Owner role in that new organization.